**Building a portfolio review with two Claude Skills**

The Claude Cookbook notebook "Claude Skills for financial applications", published October 15, 2025, generates investment documents from Python. It requires Anthropic SDK 2.0.0 or later and sets its model to `claude-sonnet-5-5`. Its portfolio workflow uses two of Anthropic's Skills, the Excel skill and the PowerPoint skill, each of which lets Claude produce files in that format.

The work proceeds in a fixed order. An Excel workbook of portfolio analytics comes first, because the investment recommendations rest on that analysis. A PowerPoint deck for the investment committee follows, condensing the workbook's insights into something brief and visual that decision-makers can take in.

Each request names its skill in a one-item list:

```python
excel_skill = [{"type": "anthropic", "skill_id": "xlsx", "version": "latest"}]
powerpoint_skill = [{"type": "anthropic", "skill_id": "pptx", "version": "latest"}]
```

The two lists share `"type": "anthropic"` and `"version": "latest"`. Switching from a spreadsheet to a slide deck means changing `skill_id` from `xlsx` to `pptx` and nothing else in the list.

Both documents are deliberately small. The workbook has two sheets, "Portfolio Overview" and "Sector Analysis & Risk", a focused scope that the notebook describes as optimized for the Skills API. The deck has five slides: a title, a performance summary, sector allocation, risk analysis and recommendations. For each of the two files, the notebook tells the reader to expect a generation time of 1-2 minutes.